Commands written with the current Kubernetes workload names need translating when a self-hosted Claude Managed Agents deployment keeps the names from 0.15.0 or earlier through `earlierNames: true` in its server values file.

| Object | Current name | Name to use |
| --- | --- | --- |
| Server's Deployment and Service | `cma-server` | `cma-onprem` |
| Migration Job | `cma-server-migrate` | `cma-onprem-migrate` |
| Each environment's Job | `cma-server-environment-<name>` | `cma-onprem-environment-<name>` |